**I'm new to Claude Docs and prefer the keyboard. After I highlight some words, how do I get to the formatting buttons and use them?**

With the text selected, press Cmd+F6 on Mac or Ctrl+F6 on Windows to reach the formatting toolbar. Once you're in it, the Left and Right arrows move from button to button, Home goes to the first button, and End goes to the last. Press Return (Enter on Windows) or Space to use a button. For a button with a drop-down, the Down arrow opens it. Either Escape or Tab takes you back to the text.